**Q: I thought a Console Admin API key was enough to send member invites, since the Admin API handles invites. Am I wrong?**

By default, yes. In a Claude Console organization, inviting members counts as a sensitive action, and by default only a token with the `org:admin` scope can perform sensitive actions. The token is the short-lived credential that acts as a person or a service account.

Service accounts and federation are also reserved for that token: a Console Admin API key can't manage them. So an onboarding script that invites people, or a job that sets up service accounts, should run with an `org:admin` token. The key keeps one ability the token lacks, which is reading the Compliance API's Activity Feed.